**Q: I've set up subagents by hand on a few projects. My understanding is that Aqua can design them for a project and save them under .claude/agents. Have I got that right?**

You have. The Aqua plugin in the Claude plugin marketplace includes `aqua-agents`, stage 5 of AQUA (AI-powered Quality & Unified Application Engineering), which creates the project's subagents. It designs a small team of agents and specifies three things for each of them: its one job, the skills it uses and the tools it may touch. Once the team is designed, `aqua-agents` writes the agents to `.claude/agents`. The listing is specific that the team is small and that every agent on it has a single job.